**My browser automation code is all `async`/`await` in Python. What should I search for in the Claude SDK to build toolset drivers that fit?**

Look for two classes, one per toolset. The async browser toolset class is `BetaAsyncAbstractBrowserToolset20260801`, and the async computer toolset class, for operating a desktop, is `BetaAsyncAbstractComputerToolset20260801`. The names differ only in `Browser` versus `Computer`.

Both toolsets are in beta, and the Python SDK's browser toolset guide and computer toolset guide cover these async classes. The SDK includes no browser, desktop, or ready-made driver, so you still supply the driver, meaning the code that operates the browser or desktop when Claude makes a call.